**`output_config.effort` on the Claude API**

`output_config.effort` is the request field that carries the Claude API effort setting. Raising or lowering it scales the depth of the model's thinking and how far the model goes with tool calls, and the model answering the request stays the same. The parameter is not exposed by every Claude model. Before planning an effort sweep, meaning a comparison of several effort levels on the same sample of requests, confirm that the target model supports it.